Usage credits, which cover Claude usage beyond a seat's included limit, are billed in two different ways depending on the plan. A Team plan pays in advance: Owners pre-purchase credits and keep spending under control with spend limits. A seat-based Enterprise plan pays afterward: the organization is billed at the end of each month for the usage that actually occurred during the billing period.